**Q: New to this. When I count tokens for Claude on Google Cloud, the version Google manages, where do my project and region go?**

Both go in the URL. Anthropic's curl example for the Token Count API (beta Messages API) on Google Cloud (Google managed) reads the Google Cloud project ID from an environment variable named `ANTHROPIC_VERTEX_PROJECT_ID` and places it after `projects/`. For the location, it uses `global`, written after `locations/`.

```
https://aiplatform.googleapis.com/v1/projects/$ANTHROPIC_VERTEX_PROJECT_ID/locations/global/publishers/anthropic/models/count-tokens:rawPredict
```

Set `ANTHROPIC_VERTEX_PROJECT_ID` to your own project ID in your shell before running curl, and the shell substitutes it into the path. The example's JSON body carries neither the project nor the location. It holds the API version, the model and the content whose tokens are counted.